Back from a week away, engineering manager Rachel wants to catch up on what one of her developers, Marcus, got done while she was gone, without asking him to write it all up.

The Windmill HR connector for Claude can pull AI recaps for her. Its marketplace listing describes these as weekly AI-generated summaries of each employee's work, "surfaced automatically from connected work tools." Because the recaps are produced automatically, Rachel only has to ask for them. The listing's own sample prompt fits her case: "What did Marcus ship last week?" The same recaps are part of the context, along with feedback and 1:1 notes, that the connector can pull when she later drafts a performance review in Windmill.